**Our tool definitions carry internal credentials. Encryption covers that, doesn't it?**

I've shipped on Claude Platform for a while and we're moving one customer to their own bucket under Enterprise Frontier Safeguards (EFS). They also send requests through our product. Since our prompts are stored encrypted in their bucket, I planned to leave the credentials where they are.

**Answer:** Take them out. A customer who both holds the EFS bucket and sends requests might infer text that your platform adds to those requests. That covers your system prompt, tool definitions, and tool results. The risk exists even with no Safety Case, meaning even when nothing from the request reaches their team for review. Keep secrets out of all of that text, and hold the bucket yourself if your prompts need to stay away from the customer.